An organization owner on a Claude Team or Enterprise plan makes two decisions about artifacts, the docs, decks, sheets and other work Claude builds on shareable pages. The owner sets which kinds of artifacts members can use. The owner also determines whether members can share artifacts with people outside the organization.